# How to print Claude API spans to the console in Ruby

OpenTelemetry represents work as spans, which are timed records of individual operations. A tracer provider is the object that creates spans and hands them to processors and exporters. The Anthropic Ruby SDK can produce spans for Claude API calls, and a console exporter lets you see them while you set things up.

**Step 1: load both libraries.** The program needs `require "anthropic"` for the Claude client and `require "opentelemetry/sdk"` for the tracing side.

**Step 2: register the tracer provider early.** Registration has to happen before the first call you want traced. Inside `OpenTelemetry::SDK.configure`, add a `SimpleSpanProcessor` that wraps a `ConsoleSpanExporter`, so that every span gets printed.

**Step 3: create the client and make a call.** The request below also carries a conversation ID, which is supplied per request in `request_options`, under the `open_telemetry` key.

```ruby
require "anthropic"
require "opentelemetry/sdk"

OpenTelemetry::SDK.configure do |config|
  config.add_span_processor(
    OpenTelemetry::SDK::Trace::Export::SimpleSpanProcessor.new(
      OpenTelemetry::SDK::Trace::Export::ConsoleSpanExporter.new
    )
  )
end

client = Anthropic::Client.new

message = client.messages.create(
  model: "claude-opus-5-6",
  max_tokens: 1024,
  messages: [{role: "user", content: "Hello, Claude"}],
  request_options: {open_telemetry: {conversation_id: "conv_42"}}
)
```

Read from top to bottom, the order matches the rule in step 2: the `configure` block runs first, `Anthropic::Client.new` follows with no arguments, and only then does `client.messages.create` send a request to `claude-opus-5-6`. The value `"conv_42"` is an example ID. It is passed along with this particular request and is not part of building the client.